The Messages API tool loop with thinking, where Claude's `thinking` block and tool call go back in a second request with the tool's result, lists twenty supported models: `claude-fable-5-2`, `claude-mythos-5-2`, `claude-fable-5-1`, `claude-mythos-5-1`, `claude-fable-5`, `claude-mythos-5`, `claude-mythos-preview`, `claude-opus-5-6`, `claude-opus-5-5`, `claude-opus-5`, `claude-sonnet-5-6`, `claude-sonnet-5-5`, `claude-sonnet-5`, `claude-haiku-5-5`, `claude-haiku-4-5-20251001`, `claude-opus-4-8`, `claude-opus-4-7`, `claude-opus-4-6`, `claude-sonnet-4-6` and `claude-opus-4-5-20251101`.